Not every organization can use message threads, the beta that lets the Claude Messages API keep a conversation on the server for a short time; one with HIPAA readiness enabled is an example where the API refuses them. A library meant to run in either case can have the SDK thread helper fall back to requests that omit `thread`. The value for that is `"continue_unthreaded"`, given at creation to TypeScript's `unsupportedRequestBehavior` or Python's `unsupported_request_behavior`.

```typescript
import Anthropic from "@anthropic-ai/sdk";

const client = new Anthropic();
const thread = client.beta.messages.thread({
  model: "claude-opus-5-6",
  max_tokens: 16000,
  unsupportedRequestBehavior: "continue_unthreaded",
});
```